**Q: I'm new to the Zoom Meeting SDK and I got a meeting showing inside a div on my page. Is there a setting that makes the video area resizable?**

There is. What you are using is Component View, the mode of the Zoom Meeting SDK for Web that embeds the meeting in a container element. Set `isResizable` to `true` under `customize.video`, as the Component View skill in the partner-built Zoom plugin shows:

```javascript
customize: {
  video: {
    isResizable: true
  }
}
```

`customize` is an option of `client.init()`. Its `video` object is also where the initial size goes, under `viewSizes.default`, for example `{ width: 1000, height: 600 }`.